An academic journal's citation-checking agent calls a lookup tool for each reference in a manuscript. Its developer wants Claude nudged about volume and page numbers as the work proceeds, without thirty identical nudges stacking up in what the model reads.

This is the main use of turn-scoped system messages, a beta feature of the Claude Messages API enabled by the header `mid-conversation-system-clear-at-2026-08-21`. Each time the model should see the nudge, append it after the `user` message that carries the `tool_result` blocks:

```json
{
  "role": "system",
  "clear_at": "next_user_message",
  "content": "Compare volume and page numbers for each reference."
}
```

Earlier copies stay exactly where they are. Only copies positioned after the last user message reach the model, so the reminder never piles up. One model needs a lighter touch: Claude Sonnet 5.5 might ignore a reminder that follows every tool result, so send reminders less often there.